**XLSX and CSV parsing in tres-import-contacts, compared**

The tres-import-contacts skill in the TRES Finance plugin for Claude Code accepts a contacts file in either of two formats and detects which one it has from the file extension. Both paths use Python and match the same header names, but each guards against different problems.

| | XLSX | CSV |
|---|---|---|
| Library | `openpyxl==3.1.5` | Built-in `csv` module |
| First attempt | A sheet named "Contacts" (case-insensitive) in a multi-sheet workbook | Comma delimiter |
| Fallback | The first sheet | Semicolon delimiter |
| Known quirk | Extra `None` rows at the bottom | Byte-order mark at the start |

**XLSX.** This path depends on a package that may be missing. In that case Claude is instructed to stop and ask the user to run:

```
python3 -m venv .venv && .venv/bin/pip install openpyxl==3.1.5
```

Since openpyxl sometimes reads surplus `None` rows at the end of a sheet, any row whose cells are all `None` or empty strings is skipped.

**CSV.** The module ships with Python, and both precautions concern how Excel writes the file. Excel adds a byte-order mark (BOM) when it saves a CSV, so the file is opened with `encoding='utf-8-sig'`. Without that setting the first header may be read as `\ufeffContact Name`, which does not match the expected Contact Name column. The second precaution concerns separators. Semicolons are common in European-locale Excel exports, so when a comma-delimited read yields a header row without the expected columns, the skill parses the file again with a semicolon as the delimiter.